Every time Claude Code finishes a change for Dmitri, he types the same reminder: "run the checks before you commit." He leads a small backend team and would rather not repeat himself.

A skill named `verify` solves this. Claude Code 2.1.286, released September 30, 2026, improved its commit guidance so that when your project skills or user skills include one called `verify`, Claude is told to run that skill right before committing. Dmitri can put his checks into a project skill with exactly that name, or into a user skill.

There is an exception. Commits that contain only documentation, and commits that contain only tests, are left out of this guidance, so Claude is not told to run `verify` before those. If Dmitri wants checks on a tests-only commit, he still needs to ask.